Quality comes first in the order of work for a Claude API application. A developer building a code review assistant would begin without restricting the model or the prompt and refine the prompt until the results are good, which reveals how well the task can be done. Chasing speed earlier could hide that level of performance. The step reserved for second place is latency optimization, the effort to shorten the model's response time.